**Typing transports and proxies in v1 of the Anthropic Python SDK**

To refer to an HTTP transport or proxy type in code built on version 1 of the Anthropic Python SDK, import it straight from `httpx2`, the library the SDK now uses for HTTP. `httpx2.BaseTransport`, `httpx2.AsyncBaseTransport` and `httpx2.Proxy` are the names to use. The `anthropic` package stopped exporting its own aliases in the upgrade from `0.x`: `anthropic.Transport`, `anthropic.ProxiesTypes`, `anthropic._types.AsyncTransport` and `ProxiesDict` are gone.

```python
# Before
from anthropic import Transport, ProxiesTypes

# After
from httpx2 import BaseTransport, AsyncBaseTransport, Proxy
```